**Q: So my Python function does some work, calls Claude, then does more work. I'd love for the whole thing to show up as one trace with the Claude part nested in it. How do I wire that up?**

Open an OpenTelemetry span of your own and make the Anthropic SDK call while it is current. Get a tracer named after your service, then use it as a context manager:

```python
from opentelemetry import trace

tracer = trace.get_tracer("my-service")

with tracer.start_as_current_span("summarize_issues"):
    message = client.messages.create(
        model="claude-opus-5-6",
        max_tokens=1024,
        messages=[{"role": "user", "content": "Hello, Claude"}],
    )
```

Here `client` is an `Anthropic()` instance. The resulting nesting has three levels: your `summarize_issues` span contains the Anthropic Python SDK span, and the SDK span contains the Claude API span.